A .NET project that already references the `Anthropic` package and now adds Amazon Bedrock access to Claude has two things to watch. First, the existing `Anthropic` reference needs to stay under version 13. Second, the region in the AWS configuration file is unusable by the Bedrock package version in question, so the `AWS_REGION` environment variable has to supply it. Both rules come with the C# install for the `bedrock-runtime` endpoint, `Anthropic.Bedrock` 0.14.1:

```bash
dotnet add package Anthropic.Bedrock --version 0.14.1
```